Claude for Microsoft 365, Anthropic's add-ins for Excel, PowerPoint, Word and Outlook, works across open files. When a user keeps a spreadsheet, a deck and a memo open side by side, changes flow between them. Anthropic's example is an assumption adjusted in Excel: the chart in PowerPoint and the number in the Word memo then update automatically. The behavior is described for files that are open.